**A training log that should remember things**

Noor coaches a youth swim club. On Claude's Free plan she had Claude build a small planner for practices, and now she wants it to keep the lap times she types in and to read session dates from her calendar.

Her planner is a custom artifact, which Claude builds beside the conversation when a request fits none of the standard kinds such as docs or decks. Asking for an artifact works on every plan, but the two abilities she wants do not. Saving entries in an artifact and connecting an artifact to your tools both require a paid Claude plan: Pro, Max, Ultra, Team or Enterprise.

After moving to one of those plans and connecting her calendar, Noor can ask in the conversation for the planner to save her times and read from the calendar.